Mei-Ling, a technical writer, has built up dozens of skills for Claude Code: style checks, changelog formatting, glossary lookups. She suspected that some of their descriptions were being cut off, so she kept shortening them to a few words each.

Her concern involves the skill character budget, the amount of space Claude Code allows for skill descriptions. Claude Code 2.1.32, released February 5, 2026, changed that budget to scale with the context window, setting it at 2% of context. As a result, users with larger context windows could see more skill descriptions without truncation.

The budget remained a limit, so a very large collection of skills can still exceed 2% of the context window. On 2.1.32 or later, though, a larger context window gives Mei-Ling's descriptions proportionally more room. Running `claude --version` tells her which version she has.